Searching for entities is covered by two tools, `entities_search_entities` and `entities_hybrid_search`. Retrieval is covered by `entities_get_entities`, `entities_get_entity_relationships` and `entities_get_entities_guide`, alongside `entities_describe_entity_hierarchy` for the hierarchy, while `entities_entity_operations` is named for operations on entities. All seven tools appear in the Claude marketplace listing of the Productboard connector, which lets Claude work directly with data in the Productboard product management platform.